Drafting a preliminary clinical trial protocol for a drug or a medical device is the job of the clinical-trial-protocol-skill, which Anthropic publishes in the anthropics/healthcare repository on GitHub. The work is split into modular steps that save their results as waypoint files. Anyone using it should note the README's disclaimers: a generated protocol carries no official FDA or IRB determination or approval, and review by a professional biostatistician, FDA Pre-Submission meetings and legal review are not replaced by it. The skill file is `plugins/healthcare/skills/clinical-trial-protocol/SKILL.md`.